`organization_on_hold` is an HTTP 400 error code from the Claude Messages API (`POST /v1/messages`). It means that Anthropic has disabled the organization for trust and safety reasons. An organization disabled for any other reason, such as billing, does not get this code. When the error includes `appeal_url`, that is where the organization can appeal.